**Q: Wasn't it Mythos that found the bugs Mozilla patched in March 2026?**

No, that batch came from a different model. In March 2026, Mozilla shipped fixes for vulnerabilities found by Claude Opus 4.6. Anthropic's cybersecurity solutions page describes Claude Opus 4.6 as the model that found hundreds of bugs in open source software, bugs that had survived decades of human review. Claude Mythos Preview enters the Mozilla story afterward: with that model, Mozilla shipped an additional 271 fixes in the April release. So the March 2026 fixes trace to Claude Opus 4.6, and the April fixes trace to Claude Mythos Preview.